**My plan for trying out Claude sign-up on our connector: copy the production client ID into a dev deployment and click through. Any problem with that?**

The dev deployment is the right idea, but the client ID is wrong. Sign-up with Claude from a connector (currently a Beta Service) is tested on a test server: a copy of both your connector and its authorization server that your listing doesn't use.

That server gets its own OAuth app. In the Claude Console, create a separate app of the same client type as your main one, so a confidential client if the main app is confidential, and set it up the same way. Register the test server's redirect URI on it, then give the test server this new app's client ID. Publishing the test app isn't necessary.